# Worked Example: Winding Down a Workspace with the Anthropic Go SDK

A team has finished a prototype and chooses to remove one user, remove one service account and archive the workspace. The program is written in Go with the Anthropic Go SDK. It already has `userID`, `serviceAccountID`, `workspaceID` and the populated params values.

```go
memberResult, err := client.Organization.Workspaces.Members.Remove(ctx, userID, memberRemoveParams)
accountResult, err := client.Organization.Workspaces.ServiceAccounts.Remove(ctx, serviceAccountID, accountRemoveParams)
archived, err := client.Organization.Workspaces.Archive(ctx, workspaceID)
```

The first call sends DELETE /v1/organizations/workspaces/{workspace_id}/members/{user_id}. Its string argument is the user's ID and not the workspace's, `memberRemoveParams` is an `anthropic.OrganizationWorkspaceMemberRemoveParams`, and `memberResult` is `*anthropic.OrganizationWorkspaceMemberRemoveResponse`. Had the team wanted to inspect or modify the membership, `Members.Get` (GET, with `anthropic.OrganizationWorkspaceMemberGetParams`) or `Members.Update` (POST, with `anthropic.OrganizationWorkspaceMemberUpdateParams`) would use the same path and user ID and return `*anthropic.WorkspaceMember`.

The second call sends DELETE /v1/organizations/workspaces/{workspace_id}/service_accounts/{service_account_id}. It is keyed by the service account ID, takes `anthropic.OrganizationWorkspaceServiceAccountRemoveParams`, and returns `*anthropic.OrganizationWorkspaceServiceAccountRemoveResponse`. Its siblings on that path are `Get`, with `anthropic.OrganizationWorkspaceServiceAccountGetParams`, and `Update`, with `anthropic.OrganizationWorkspaceServiceAccountUpdateParams`. They send GET and POST, also take the service account ID, and return `*anthropic.ServiceAccountWorkspaceMember`.

The third call is the only one of the three that takes the workspace ID positionally. It uses POST, at /v1/organizations/workspaces/{workspace_id}/archive, and `archived` is `*anthropic.Workspace`. A call to `client.Organization.Workspaces.Delete` would not compile, since the service's methods are `New`, `Get`, `Update`, `List` and `Archive`.